To stop a model from navigating to an address while it drives a browser through the Anthropic Python SDK, raise `ToolError` (imported from `anthropic.tools`) in a function that receives the context and the URL. To let the navigation proceed, have that function return `None`. The function is passed as `url_policy` to your driver for `browser_toolset_20260801`, a subclass of `BetaAbstractBrowserToolset20260801` called `MyBrowser` below. Its coverage has a gap: `reload`, `back` and `forward` are not submitted to it.

```py
from anthropic.tools import ToolError

def only_iana(context, url):
    if url != "https://iana.org/":
        raise ToolError("blocked: address refused")
    return None

browser = MyBrowser(backend, url_policy=only_iana)
```